**Q: Claude Code has frozen in the middle of a task. I'm nervous about killing the terminal because I've got a long conversation going. What should I do?**

Start with Ctrl+C, which attempts to cancel the operation that is currently running. If Claude Code still doesn't respond, you may need to close the terminal and start again.

You can return to the conversation afterward. Open a new terminal, change to the same directory you were working in, and run:

```bash
claude --resume
```

That picks the session back up. Make sure you run the command from the directory where the frozen session was running.